**Q: Want my formatter to run every time Claude Code edits a file. Possible without asking each time?**

Yes, with a hook. In Claude Code, a hook is a shell command that runs automatically at a defined point in Claude's lifecycle. Examples of those points are before a tool runs, after an edit and on session start, so your formatter belongs on the point that comes after an edit.

Auto-formatting is one of the common uses of hooks, together with linting and blocking unsafe commands. Because the command runs automatically at its defined point, you don't have to request it in each prompt. To check what is set up, run `/hooks`, which shows the hook configuration for tool events.